**Q: We never bothered with prompt caching on Claude Haiku 4.5 because our 2,000-token system prompt was too short. Worth another look on Claude Sonnet 5.6?**

Yes. Prompt caching requires a prompt to reach a minimum length, and that minimum cacheable prompt is 512 tokens on Claude Sonnet 5.6. On Claude Haiku 4.5 it's 4,096 tokens, which is why your system prompt didn't qualify. It clears the new minimum.

People migrating from Sonnet models gain too. The minimum is 1,024 tokens on Claude Sonnet 5, Claude Sonnet 4.6, Claude Sonnet 4.5 and Claude Sonnet 4, so Claude Sonnet 5.6 can cache shorter prompts than any of them.